Capturing newsletter subscribers through QR codes, offline events, quizzes or referrals is a use that one Claude plugin's listing advertises. Social DMs, comment keywords and blog traffic appear in the same list of capture routes. The claim comes from the marketplace page for Email List Growth - Automations.app, a plugin of 16 email list growth skills listed on claude.com.